# Update Workspace Member in the Claude API

Among the beta organization endpoints of the Claude API is Update Workspace Member, which changes the workspace role that a User holds in a Workspace. A request identifies the Workspace and the User, and it states the role that the User should hold from then on.

The endpoint lives on `https://api.anthropic.com` and uses the POST method:

```
POST /v1/organizations/workspaces/{workspace_id}/members/{user_id}
```

The two placeholders in braces are path parameters, and both are strings. The first, `workspace_id`, is the ID of the Workspace. The second, `user_id`, is the ID of the User whose role is changing. Because these IDs are part of the URL, the request body is left to describe the change itself. It does so with `workspace_role`, a parameter of type `BetaWorkspaceRole` that gives the new workspace role for the User.

The endpoint returns a `BetaWorkspaceMember` object. An example response with HTTP status 200 looks like this:

```json
{
  "type": "workspace_member",
  "user_id": "user_01WxYzAbCdEfGhJkMnPqRsTu",
  "workspace_id": "wrkspc_01AbCdEfGhJkLmNpQrStUvWx",
  "workspace_role": "workspace_admin"
}
```

Three names from the request reappear in this example: `workspace_id` and `user_id` from the path, and `workspace_role` from the body. The fourth key, `type`, has the value `"workspace_member"`. Note that this value differs from the object's type name, `BetaWorkspaceMember`, so code that inspects the JSON should compare `type` with the lowercase string.